**Decision guide: choosing among Claude Code's three MCP server settings**

Claude Code has three similarly named settings that concern MCP servers: `managedMcpServers`, `allowedMcpServers` and `deniedMcpServers`. Anthropic's changelog introduces the first as a new managed setting for IT and admins, applying to the Team, Enterprise and API account types, and explains how the other two relate to it. The right choice depends on the goal and on who supplied the server.

**Goal: every user should have the same servers from day one.** Use `managedMcpServers`. It lets the organization provide HTTP or SSE MCP servers to each Claude Code user, and the servers it provides are known as managed servers.

**Goal: control the servers that people add on their own.** This is the job of `allowedMcpServers`. Its reach is limited to servers that users add themselves, which leaves managed servers outside its scope.

**Goal: keep a managed server off.** Use `deniedMcpServers`. The changelog's instruction is direct: "To keep a managed server off, use deniedMcpServers." Editing `allowedMcpServers` is the wrong move in this case, because that setting does not govern servers that the organization provides.

When the choice is unclear, an admin on a Team, Enterprise or API account can start by asking where the server came from. If a user added it, `allowedMcpServers` governs it. If the organization supplied it through `managedMcpServers`, then `allowedMcpServers` has no say, and `deniedMcpServers` is the way to keep it off.